**Q: I'm new to this. What are the basic steps for producing a GIF with the slack-gif-creator skill?**

The core workflow of slack-gif-creator, a skill in Anthropic's anthropics/skills repository for making Slack-optimized GIFs, has three steps. First, create a `GIFBuilder`, imported from `core.gif_builder`, with a width, height and frame rate. Second, generate frames in a loop with the PIL imaging library, draw on each one, and pass it to `add_frame`. Third, save with optimization.

```python
from core.gif_builder import GIFBuilder
from PIL import Image, ImageDraw

# 1. Create builder
builder = GIFBuilder(width=128, height=128, fps=10)

# 2. Generate frames
for i in range(12):
    frame = Image.new('RGB', (128, 128), (240, 248, 255))
    draw = ImageDraw.Draw(frame)

    # Draw your animation using PIL primitives
    # (circles, polygons, lines, etc.)

    builder.add_frame(frame)

# 3. Save with optimization
builder.save('output.gif', num_colors=48, optimize_for_emoji=True)
```

This example produces 12 frames at 128x128, the size the skill recommends for emoji GIFs.